**Does HIPAA readiness rule out measuring prompts first?**

*I'm writing an internal cheat sheet of Claude API features. In the HIPAA column I put "no" next to token counting, since it's only a helper call. Correct?*

Change that cell to Eligible. Token counting, the feature that returns an estimate of a message's input tokens before the message is sent to Claude, is eligible for HIPAA readiness. The status applies to the `/v1/messages/count_tokens` endpoint, so a workload that needs HIPAA readiness can count tokens there.

If your sheet also has a column for zero data retention, the entry reads differently. The same endpoint is Eligible for zero data retention too, but with a qualifier: restrictions apply to Covered Models.